`ANTHROPIC_AUTH_TOKEN`, `auth_token` and the `Authorization` header are three ways to present a customer's OAuth access token in Claude Platform Linked billing (beta), in place of your operator service account's credential. The `ant` CLI reads the variable, which you set for the command. A raw HTTP request carries the token as a bearer token in the header and omits `x-api-key`. The Anthropic Python SDK takes it when the client is built:

```python
client = anthropic.Anthropic(auth_token=customer_access_token)

message = client.messages.create(
    model="claude-opus-5-6",
    max_tokens=1024,
    messages=[{"role": "user", "content": "Summarize this ticket."}],
)
```

Unset `ANTHROPIC_API_KEY` wherever the token is used.